**Q: What does `stop_reason: "model_context_window_exceeded"` mean? My request to a Claude 4.5 model went through fine, but the response ended with that value.**

Generation ran into the context window limit. The context window holds the input and also the output that Claude generates. On Claude 4.5 models and newer, the Claude API accepts a request even when input tokens plus `max_tokens` add up to more than the window size. If generation then reaches the limit, it stops with the value you saw.

Take a 200k-token window, 190,000 input tokens and a `max_tokens` of 20,000: the request is accepted, although the sum is too large. Earlier models return a validation error in that situation by default. Input that alone exceeds the window gets a 400 `invalid_request_error` on every model.